**Example call prep prompt for Claude Cowork**

This call prep prompt can be copied into Claude Cowork, with Northwind as the example account:

```
I'm meeting Northwind tomorrow. From the Salesforce record, the last three Gong transcripts, and the mutual action plan, write the prep sheet: where the deal is, what they care about, the two or three asks I should make on this call, and the likely objections with our response.
```

It names three inputs for Claude to draw on and four parts for the finished sheet. The prompt works with or without the Sales plugin.